An engineer at a mid-sized software firm has read about large language ports done with AI agents and wants a ready-made starting point. She also wants to tell her manager accurately whether it is the same tooling those famous ports used.

Anthropic offers a Migration starter kit, linked from its July 16, 2026 article "How Anthropic runs large-scale code migrations with Claude Code." The kit is a generalized template of the migration process the article describes. Anthropic attaches a clear note: it is not what the specific ports ran on. Neither Jarred Sumner's migration of Bun from Zig to Rust nor Mike Krieger's Python-to-TypeScript port used it. She can present it as a template of the general process, not as the exact setup behind those results.